# Team style guide: writing `run` functions

These rules cover tools that we define with `betaZodTool`, a beta helper in the Anthropic TypeScript SDK. Such a tool describes its input with a Zod schema and does its work in a `run` function, which `client.beta.messages.toolRunner()` calls.

**Rule 1: keep the two imports apart.** The helper and the error class come from different modules.

```typescript
import { betaZodTool } from "@anthropic-ai/sdk/helpers/beta/zod";
import { ToolError } from "@anthropic-ai/sdk/resources/beta/messages";
```

**Rule 2: reject bad input with `ToolError`.** Throwing it from `run` reports the problem to the model. Here `isValidUrl` is our own check:

```typescript
if (!isValidUrl(input.url)) {
  throw new ToolError(`Invalid URL: ${input.url}`);
}
```

**Rule 3: errors carry text only.** Give `ToolError` a string or text blocks. The Claude API rejects an error result that holds any other content.

**Rule 4: word plain errors for the model too.** If an ordinary `Error` is thrown, its message is converted to a text content block, so the message should make sense to Claude.

**Rule 5: images leave through `return`.** An async `run` may return image content. Our `take_screenshot` tool, whose schema is `z.object({ url: z.string() })`, ends this way, with `result` holding the output of our capture function:

```typescript
return [
  {
    type: "image",
    source: { type: "base64", data: result.screenshot, media_type: "image/png" }
  }
];
```

**Rule 6: a picture of a failure is returned as well.** When Claude needs to see a broken page, return the screenshot from `run` instead of throwing. Rule 3 explains why an error cannot deliver it.